Putting the background flag first, as in `claude --bg --name nightly-audit "<task>"`, is how to start a background session after Claude Code failed to interpret the flag's position. If `--bg` or `--background` appears where it might be either the flag or plain text, nothing launches, the exit code is 1, and this line prints:

```text
Couldn't tell whether --bg is a flag or text here, so nothing was started. To start a background session put it first: claude --bg <prompt>
```

For someone who typed the long form, the line says `--background` in place of `--bg`.